Growers chat all morning with a greenhouse advisor built on Claude Opus 5.6 through Claude Models on Google Cloud (Anthropic managed). Sensor readings come from a remote MCP tool server whose vendor often adds tools. On this model, as on Claude Sonnet 5.6, Claude Fable 5.2 and Claude Mythos 5.2, such a change counts as a history edit, so the next request can return a 400.

The developer pins the tool list for the beta MCP connector in three steps:

1. Send beta `mcp-client-2026-09-15` in place of `mcp-client-2025-11-20`, on every request.
2. Pass each assistant message back unchanged, including its `mcp_tool_listing` blocks.
3. Fix the display code that reads `content[0]`, which must now skip those blocks.

The `mcp-client-2026-09-15` beta is available on the Claude API and on Claude Models on Google Cloud (Anthropic managed), so this deployment qualifies.